**Surely adding one property to a tool's `input_schema` only touches the tools part of the Claude prompt cache? My system prompt and history are identical.**

The damage is wider than that. The Claude API cache is a prefix hierarchy, `tools` → `system` → `messages`, and a change at one level invalidates that level plus everything after it. Since `tools` comes first, modifying a tool definition invalidates the whole cache: tools, system and messages.

On models with preserved thinking there is a second consequence. Editing the tools invalidates the thinking blocks that come after the edit, and a request that sends those blocks back can get a 400 error. To avoid that error, change tools by appending a message to the conversation instead of editing the definition in place.